Claude Platform on AWS has classifier refusals available in the Messages API on nine models: Claude Fable 5.2, Claude Fable 5.1, Claude Fable 5, Claude Opus 5.6, Claude Opus 5.5, Claude Opus 5, Claude Sonnet 5.6, Claude Sonnet 5.5 and Claude Haiku 5.5. The list includes no Claude Mythos model. A classifier refusal is the response sent when a safety check declines a request, and it holds no answer or only part of one.